Six months into building a crop-insurance quoting engine, a team learns that its company will soon reach Claude through Microsoft Foundry instead of Amazon Bedrock. Their agent relies on Claude asking for shell commands that rebuild rate tables, and the lead wonders whether that ability survives the move.

It does. The agent uses the Claude bash tool (current version `bash_20250124`), in which Claude requests a command and the application runs it. The tool is available through the Messages API, for all models, on these platforms:

- Claude API
- Amazon Bedrock
- Amazon Bedrock (bedrock-runtime)
- Claude Platform on AWS
- Claude Models on Google Cloud (Anthropic managed)
- Claude Models on Google Cloud (Google managed)
- Microsoft Foundry

Both the old platform and the new one appear on that list. On either, the team's own application owns the bash session and runs the commands.